Work that is already underway in a Claude Managed Agents session can still be resolved after the session pauses at its budget (`budget_reached`) or stops to wait on the client (`requires_action`). The client may confirm a tool with `user.tool_confirmation`, return output with `user.tool_result` or `user.custom_tool_result`, or send `user.interrupt`. None of the four begins anything new, and as a group they are called settle events.